A machine-learning team has a release agent on Claude Managed Agents that already reads tickets from Linear's GraphQL API through a call made on the team's server. Now the agent must also open pull requests with the `gh` CLI and run an eval script installed only on that server. The developer expects to design a new mechanism for each.

One pattern serves all three. The host-side custom tool pattern works for third-party APIs like Linear's, for the `gh` CLI, for local eval scripts, and for anything else that needs host-side authentication or binaries.

For each job, the team declares a custom tool on the agent without credentials. The orchestrator, the process reading the session's SSE stream, waits for an `agent.custom_tool_use` event whose `evaluated_permission` is `'allow'`, runs the request, command or script on the host, and sends the output back as `user.custom_tool_result` through `events.send()`.